**Q: We upgraded our Python agent to the Claude Agent SDK and I'd like it to keep using Claude Code's system prompt like it did before. What do I pass?**

Give `ClaudeAgentOptions` a `system_prompt` dictionary that names the `claude_code` preset. You need this because v0.1.0 switched the default to a minimal system prompt, whereas v0.0.x of the Claude Code SDK applied Claude Code's prompt automatically.

```python
from claude_agent_sdk import query, ClaudeAgentOptions
import asyncio


async def main():
    async for message in query(
        prompt="Hello",
        options=ClaudeAgentOptions(
            system_prompt={"type": "preset", "preset": "claude_code"}
        ),
    ):
        print(message)


asyncio.run(main())
```